A front-end designer has been handed the raw output of a home-renovation assistant that uses Claude on Google Cloud's Vertex AI to look things up online. The current screen dumps everything into one grey box, with answer, links and quotations run together, and she has to decide where each part belongs.

The response structure of Claude's built-in web search tool is designed for rich UI rendering, and there is a typical layout for it. An app displays text blocks (`TextBlock`) as regular content. It shows the web search results as a reference list at the top, where each `WebSearchResultBlock` supplies a title and URL. It renders citations (`CitationsWebSearchResultLocation`) inline, with links back to the cited material. Finally, it highlights the cited text to show how Claude supports its statements.

Her mock-up therefore needs four visual treatments in place of one box.